It is Yuki's first day on a team that builds a museum-quality plant identification guide with the Claude API. She has `ant`, the command-line tool, installed, her organization has several workspaces, and she doesn't know how her laptop will learn which one to use.

One command settles it:

```bash
ant auth login
```

Her browser opens. On the first sign-in, she selects an organization if she belongs to more than one, and then a workspace. Yuki belongs to a single organization, so she goes straight to choosing the workspace that her team uses for the guide.

The CLI then stores an access token on her computer for that selected workspace. The token is short-lived and scoped to that one workspace, and requests made with it act as Yuki. She never creates or copies a key.